`recalc.py` is the script that the `xlsx` skill in Anthropic's claude-agent-sdk-demos Excel demo uses to recalculate formula values. It depends on LibreOffice, which it configures automatically the first time it runs, and the skill tells Claude that it can assume LibreOffice is installed. The skill's workflow runs it on a saved workbook like this:

```bash
python recalc.py output.xlsx
```